Searching the Claude API for a "be extra thorough and use helpers" parameter turned up nothing for Zainab, who builds tooling for a crossword-publishing app. No such parameter exists. Anthropic's Python orchestration mode example assembles the behavior from documented features.

Mid-conversation system messages carry the mode reminders while the top-level `system` field stays fixed, and they work only on supported models and platforms. Effort uses a level the API accepts, here `xhigh` with `claude-opus-5-6`, set at the top level of the request with no beta header. Tool use covers defining tools and handling their calls and results. Each request to `client.messages.stream` includes:

```python
output_config={"effort": EFFORT},
tools=[WORKFLOW_TOOL, BASH_TOOL],
```

`WORKFLOW_TOOL` fans subtasks out to parallel subagents. `BASH_TOOL` is the Anthropic-defined bash tool, which the example runs locally with no sandbox, so Zainab should try it only in an environment she is comfortable exposing.